**Q: We already restrict SSH hosts with an allowlist in Claude Desktop, so it shouldn't matter where the ssh binary lives, right?**

The location matters. In Claude Desktop on 3P, `sshHostAllowlist` lists the hosts for which SSH sessions in Code are turned on, and `sshClientPath` (since version 1.46388.1) names the OpenSSH `ssh` program the app runs to reach them. Anyone who can replace that program can see SSH passwords and can get around both keys, including the allowlist you are relying on.

Point `sshClientPath` at a path that users cannot write to. Confirm that the program exists there on each device that receives the key, because the app never substitutes another `ssh`, and SSH sessions fail if the program is missing.